**Our nightly Claude Code evals are slow. I heard `--bare` speeds up `claude -p`, so I'll just add it?**

Leave it out of this suite. Claude Code's `--bare` flag does make a non-interactive run start faster, but it gains that speed by skipping CLAUDE.md, skills, and hooks. An eval suite that tests agent configuration exists to check whether changes to those very files keep the agent working to the same standard. With `--bare`, the runs would skip the configuration under test. Claude Academy's AI-native SDLC playbook says not to add the flag to such a suite for that reason.